**Q: Porting a Python example to Go. What are the mount path and token fields called there, and how do they behave?**

On a Claude Managed Agents (beta) `github_repository` resource, the names vary by SDK language:

| Python | Java, PHP | C#, Go |
| --- | --- | --- |
| `mount_path` | `mountPath` | `MountPath` |
| `authorization_token` | `authorizationToken` | `AuthorizationToken` |

The mount path is optional. Skip it and the repository lands at `/workspace/<repo-name>`, so `https://github.com/org/repo` ends up at `/workspace/repo`.

For a private repository, the token you pass must have access to that repository. It's the same personal access token flow that every repository mount uses, whether or not the repository contains skills.